A newsroom's headline-testing team is locked out of the Claude Console, and the administrator is tempted to pick the broadest access level just to finish quickly.

The team uses Claude Models on Google Cloud (Anthropic managed). When an administrator allows its Claude Console app in the Google Admin console, **Access to Google data** has three choices. **Specific Google data** limits the app to scopes that the administrator specifies. **Limited** lets the app access only unrestricted Google services, and it fits an organization that doesn't restrict any Google services. **Trusted** opens all Google services, restricted and unrestricted.

**Trusted** is for cases where neither other option can be used. The Claude Console requests only `openid`, `email` and `https://www.googleapis.com/auth/claude.api`, but **Trusted** doesn't hold it to those scopes. This newsroom restricts no Google services, so the administrator selects **Limited**.